**Platforms that offer context editing**

Context editing has beta status on every platform that supports it. Those platforms are:

- Claude API
- Amazon Bedrock
- Amazon Bedrock (bedrock-runtime)
- Claude Platform on AWS
- Claude Models on Google Cloud (Anthropic managed)
- Claude Models on Google Cloud (Google managed)
- Microsoft Foundry

The feature selectively clears content, such as tool results and thinking blocks, from a conversation history as it grows.